The comparable companies table in Task 5 of the initiating-coverage skill (equity-research plugin, Anthropic's anthropics/financial-services repository) has this expected format:

```
Company      Ticker  Mkt Cap  EV/Rev  EV/Rev  EV/EBITDA  EV/EBITDA  P/E   Rev     EBITDA
                     ($B)     LTM     NTM     LTM        NTM        NTM   Growth  Margin
[5-10 peers plus target, then statistical summary]
```

Its rows list 5-10 peer companies plus the target company, followed by the statistical summary. EV stands for enterprise value, LTM for last twelve months and NTM for next twelve months. EV/Revenue and EV/EBITDA appear on both bases, while P/E appears only on an NTM basis.